# Three Development Redirects for Zoom OAuth Compared

A Zoom OAuth app needs a redirect URL, the address where Zoom sends the authorization `code` after the user approves. The OAuth setup guide in the partner-built Zoom plugin for Claude (Anthropic's knowledge-work-plugins repository) describes three options for developers who have no redirect endpoint yet.

| | Plain `localhost` | `ngrok` tunnel | `webhook.site` |
|---|---|---|---|
| Example | `http://localhost:3000/oauth/zoom/callback` | `https://your-subdomain.ngrok.app/oauth/zoom/callback` | `https://webhook.site/your-token` |
| How the code arrives | Copied from the browser URL | Your own app receives the callback | Query string of a captured request |
| Code exchange | No automatic exchange or refresh | Can be automatic | You do it yourself |
| Main drawback | Copy/paste every time | Local service exposed to the internet | Not a full OAuth backend |

With `localhost`, the browser may show a failed page load if nothing handles the callback, yet `code` and `state` can still be copied and pasted into Claude or the terminal. No tunnel or third-party service is involved, and the code stays on the machine.

The guide calls `ngrok` the best match for the real OAuth flow. It requires a local server plus the tunnel, and the callback should be kept narrow and temporary.

For a single capture, `webhook.site` is described as the fastest path, needing no local server. The code is sensitive, so it should be exchanged immediately, the service used only for short-lived development testing, and shared or long-lived capture URLs avoided.

The guide's recommendation: `localhost` for a one-off code copied manually, `ngrok` for a real integration or a repeated flow, and `webhook.site` only for quick one-off testing before a callback handler exists.